# Decision guide: identifying users and teams in the Claude for M365 audit trail

Claude for M365 can route its OpenTelemetry audit trail to your own collector. How you tie a span to a person depends on the sign-in path.

**Do users sign in to Claude Enterprise with OAuth?** Identity is already present. The trail has prompts, tool inputs and outputs, and document URLs, along with `user.email`, `user.account_uuid`, and `organization.id`. The `otlp_resource_attributes` key, which adds custom labels to telemetry, is ignored when users sign in with a Claude account. Collector settings then come from the Claude admin console or, for members signing in through the Enterprise Admin Console, from that console.

**Is it a direct-provider deployment (Bedrock, Vertex AI, Foundry, or a gateway)?** You get prompts, tool inputs and outputs, and document URLs. Claude user identity is absent unless members sign in through the Enterprise Admin Console. A per-user entry in `otlp_resource_attributes` is one way to attribute the spans.

**Which channel should carry the key?** There are three.

| Need | Channel | Condition |
| - | - | - |
| Same label for everyone | Manifest | Write `&` as `&amp;` in the manifest XML |
| Label per user or team | Bootstrap endpoint | With `entra_sso=1`, the add-in sends the user's Microsoft Entra token on each bootstrap request |
| Label per user | ID token claim | Requires your own Entra app registration |

A shared label is appended to the manifest's taskpane URL like this:

```text
&amp;otlp_endpoint=https://otel-collector.example.com&amp;otlp_resource_attributes=deployment.environment=prod
```

**Does a manifest value name a person or team?** Move the key after `#`. Anything after `?` is sent by the browser to `pivot.claude.ai` on every load of the add-in.